**One publisher for the Operations Command Center dashboard**

Duplicate dashboards with the same numbers leave a meeting arguing over which one is right, according to the reasoning written into the Claude for Manufacturing plugin's morning report skill. Publishing is therefore left to `morning-plant-pulse`, the only skill that creates or updates the Operations Command Center dashboard or writes a day record. A standalone morning report closes instead with a placement line, "save it over yesterday's". The skill held to this no-publish rule when it runs by itself is `daily-production-report`.